# Decision guide: accounts and limits in Claude Code 2.1.77 to 2.1.80

**You want to authenticate with API billing.** Use the `--console` flag that Claude Code 2.1.79 added to its login command. It signs in through Anthropic Console:

```bash
claude auth login --console
```

**You want to see how much of your Claude.ai rate limit is used.** Have a statusline script read the `rate_limits` field, available from 2.1.80. It reports on a 5-hour window and a 7-day window, with `used_percentage` for usage and `resets_at` for the reset.

**You want something to run when a rate limit ends a turn.** Attach a hook to `StopFailure`, an event added in 2.1.78. It fires whenever an API error ends the turn, and authentication failures count as well as rate limits.

**You need to know how long a response can be.** This limit is on output tokens, and it depends on the model. Claude Code 2.1.77 raised the default maximum output for Claude Opus 4.6 to 64k tokens. It also lifted the upper bound to 128k tokens, a figure that covers Opus 4.6 and Sonnet 4.6.

**You are working in VS Code and have to leave your desk.** Run `/remote-control`, which 2.1.79 added to VS Code. It bridges the session to claude.ai/code, and you can carry on from a browser or a phone.